**When the honest answer is "couldn't tell"**

An ad that clearly omits its APR and an ad where disclosure cannot be determined are different cases, and a moderation engine should not merge them. The Claude Cookbook's "Content policy enforcement with Claude" pipeline keeps them apart with three-valued logic: false and null are handled separately, and a rule that would fire but cannot be confirmed yields `needs_review`. To make this possible, the schema declares certain fields nullable on purpose, typing `apr_disclosed` as `boolean | null`.